**What `/pr [URL]` fetches**

`/pr [URL]` makes Claude Code collect three things about a pull request: the diff, the review comments and the CI status. Claude Code then reads the changed files in their full repository context. For example:

```
> /pr https://github.com/example/api/pull/4471
```

This retrieves the diff, comments and CI status of pull request 4471. The command depends on an authenticated GitHub CLI, which is set up by running `gh auth login` once.